**Only the model name changed, and requests now fail**

An integration that used extended thinking on an earlier Claude model is pointed at Claude 4.7, with the rest of the request left alone, and the Claude API returns a 400 error. One thing to check is the thinking configuration, because Claude 4.7 and later models reject `budget_tokens`. Remove that parameter and switch to adaptive thinking, then set the depth of thinking through effort. That combination is the recommended setup from Claude 4.6 onward.